**Template: Briefing the Subagent That Sorts Failures**

A stalled `/claude-api hillclimb` loop hands its remaining train-split failures (failing cases from the set read while iterating) to an analyzer subagent for root-cause sorting. Spawn a fresh one, under the same isolation as the analyzer used in ordinary rounds. The brief below is one possible wording. "Artifact" means the part of the Claude-powered app being tuned against the eval.

> Assign every remaining train failure to one root cause. Open each transcript and read as far as you need to tell the cause. The buckets are artifact gap, grader disagreement, harness/infra, structural and variance.
>
> Choose **grader disagreement** if the output looks right to you and was still marked wrong. Choose it also if the prompt requests one thing and the rubric rewards another. These cases lead to a grader repair and not to more content.
>
> Choose **harness/infra** if the case died before producing anything scorable: an auth failure, a timeout, a rate limit or an environment setup problem. Inspect zero scores too. Some harnesses score the failure instead of raising an error, so look for exhausted retries, stall ceilings or empty outputs.
>
> Choose **structural** if the needed content is in the artifact and the model never got to it, if one review finding keeps returning across rounds, or if one dimension (a language, a provider) lags whichever feature was targeted.
>
> Choose **artifact gap** if the model lacked the fact and was guessing or searching, and **variance** if the case flips between identical-code runs.
>
> If nothing fits, say so and leave the case unassigned.

Unassigned cases carry information. They suggest that the artifact may not be the bottleneck for that slice, so the main session offers the user a change of target.